For some hook events in the TypeScript Agent SDK, a string of extra context is the only event-specific data that can be returned beside the event name. The field is the optional `additionalContext`, and the events limited to it include `Setup`, `Stop`, `Notification`, `SubagentStart`, `SubagentStop`, `PostToolBatch`, `PostToolUseFailure` and `UserPromptExpansion`. One event takes a lone optional `retry` boolean and no context string at all, and that event is `PermissionDenied`.

```typescript
type Examples =
  | { hookEventName: "Setup"; additionalContext?: string }
  | { hookEventName: "PermissionDenied"; retry?: boolean };
```